A team with one service written against Converse and another written against InvokeModel can have Claude work with PDF documents from both. On Amazon Bedrock (`bedrock-runtime`), PDF support is available through the Converse API as well as the InvokeModel API, so neither service has to be rewritten to get it. Bedrock's 20 MB limit on request payloads still matters when the documents are large.